# Questions and answers: phone, camera, device, network and canvas callbacks in the Zoom Video SDK for Linux

These answers draw on the Linux API reference in the partner-built Zoom plugin (`anthropics/knowledge-work-plugins`), which lists the methods of the C++ callback interface `IZoomVideoSDKDelegate`.

**Which callbacks cover phone and CRC calls?**
There are two phone callbacks and one CRC callback:

```cpp
virtual void onInviteByPhoneStatus(PhoneStatus status, PhoneFailedReason reason) = 0;
virtual void onCalloutJoinSuccess(IZoomVideoSDKUser* pUser, const zchar_t* phoneNumber) = 0;
virtual void onCallCRCDeviceStatusChanged(ZoomVideoSDKCRCCallStatus status) = 0;
```

**What do the camera control callbacks carry?**
An incoming request, `onCameraControlRequestReceived`, brings the user, a `ZoomVideoSDKCameraControlRequestType` and an `IZoomVideoSDKCameraControlRequestHandler*`. The result callback is `onCameraControlRequestResult(IZoomVideoSDKUser* pUser, bool isApproved)`. A separate multi-camera callback, `onMultiCameraStreamStatusChanged`, brings a status, the user and `IZoomVideoSDKRawDataPipe* pVideoPipe`.

**Where do device changes appear?**
Volumes arrive as two unsigned integers, `micVolume` and `speakerVolume`, in `onMicSpeakerVolumeChanged`. The other device callbacks are `onAudioDeviceStatusChanged`, `onTestMicStatusChanged`, and the argument-free `onSelectedAudioDeviceChanged()` and `onCameraListChanged()`.

**What belongs to the network group?**
It contains `onUserVideoNetworkStatusChanged`, `onProxyDetectComplete()`, `onProxySettingNotification` with an `IZoomVideoSDKProxySettingHandler* handler`, and `onSSLCertVerifiedFailNotification` with an `IZoomVideoSDKSSLCertificateInfo* info`.

**How is a failed canvas subscription reported?**
Video uses `onVideoCanvasSubscribeFail` and share uses `onShareCanvasSubscribeFail`. The arguments of both are a `ZoomVideoSDKSubscribeFailReason`, a user and a `void* handle`.

**What follows the canvas group in the interface?**
Next come `onAnnotationHelperCleanUp`, `onAnnotationPrivilegeChange` and `onAnnotationHelperActived`, then `onVideoAlphaChannelStatusChanged(bool isAlphaModeOn)`. The last two methods are `onSendFileStatus` and `onReceiveFileStatus`, which pair an `IZoomVideoSDKSendFile*` or `IZoomVideoSDKReceiveFile*` with a `const FileTransferStatus&`.